Performance comparison is the third step in deciding whether to upgrade or change a Claude model, and it covers three measures. The first is accuracy of responses, the second is response quality, and the third is handling of edge cases. The comparison follows testing with the application's actual prompts and data, and it comes before the final step of weighing performance and cost tradeoffs.